The tech lead of an online-course marketplace is about to turn on live streaming of tool input across several services and wants to know which tools need extra checking code.

With `eager_input_streaming: true` the Claude API stops validating a tool's input, so the protection depends on the SDK helper that defines the tool for the Tool Runner (beta):

| Helper | What happens with bad input |
| --- | --- |
| TypeScript `betaZodTool` (Zod) | Validated; `run` is never called on failing input |
| Python `@beta_tool` on a function with typed parameters | Validated; `run` is never called on failing input |
| Java annotated classes, Go struct tags, Ruby `BaseTool` | A missing required field gets through |
| TypeScript `betaTool()`, PHP `BetaRunnableTool` | `run` receives whatever was parsed |

Tools in the first two rows need no added schema check. Tools in the last two rows need validation inside `run`, or the flag left off for that tool.